**Getting the newest Opus in Slack without a version number**

No version number is needed to get the most recent Opus model an organization offers. A user can write "use the latest Opus here" to Claude in Slack, and Claude resolves the request to the newest model in that line available to the organization. This works because Claude Tag (Team and Enterprise plans) accepts a model family in place of a version when switching models.